**Avoiding doubled text on screen after resuming a Claude stream**

If a paused stream showed "An ind" and then stopped mid-block, the resuming stream begins that block over and sends "An ind" a second time. A display that has shown those characters should skip them. The Claude API's Resumable Messages beta marks the repeat on the `content_block_delta` event:

```json
{"type": "content_block_delta", "index": 0, "replayed": true, "delta": {"type": "text_delta", "text": "An ind"}}
```

The marker is the `replayed` field, which switches to `false` on fresh output such as "ex speeds up".